**Why sessions still show the old version after a host update**

An operator installs a newer Claude Code on a bare host, but sessions keep running the previous version. That is expected until the runner is next started, which is when a host-level update applies. Sessions don't update themselves either, since auto-update is disabled within them. In the default setup they run the self-hosted runner's own binary, so their version is whatever the host or image provides. This describes self-hosted environments, a public beta for Team and Enterprise plans.